The `requests` argument of `client.messages.batches.create()` in the Anthropic TypeScript SDK is an array, and the call submits its entries as one Message Batch. Every entry carries a `custom_id`, which is its identifier, and `params`, which holds exactly the same fields as a standard Messages API request.

```typescript
const batch = await client.messages.batches.create({
  requests: [
    {
      custom_id: "my-first-request",
      params: {
        model: "claude-opus-5-6",
        max_tokens: 1024,
        messages: [{ role: "user", content: "Hello, world" }]
      }
    },
    {
      custom_id: "my-second-request",
      params: {
        model: "claude-opus-5-6",
        max_tokens: 1024,
        messages: [{ role: "user", content: "Hi again, friend" }]
      }
    }
  ]
});
```